**List management in Harmonic for Claude**

Harmonic's Claude marketplace listing lets users create and manage lists of companies and lists of people. Each list type has three tools: one to create a list, one to add to it and one to get its entries.

For companies:

```
create_company_list
add_companies_to_list
get_company_list_entries
```

For people:

```
create_people_list
add_people_to_list
get_people_list_entries
```